# Two Architectures for Applications Built on Claude

A developer building an AI-powered application with Claude has to pick between two main architectural patterns, the workflow and the agent. Neither is better in every case. Each carries its own advantages and trade-offs, and each suits a different kind of scenario.

## The workflow

A workflow is a series of calls to Claude that the developer defines in advance to solve a known problem or a known set of problems. A recipe is a good comparison. The cook knows exactly which ingredients are needed and which steps come in which order, and the developer of a workflow has the same knowledge about the application.

## The agent

An agent starts from a different arrangement. The developer hands Claude a set of basic tools and a task, and expects Claude to formulate its own plan for using those tools to finish the task. No predetermined path exists for Claude to follow, so it is expected to work out creatively how to deal with the challenges it meets.

## What each pattern offers

The practical difference lies in who decides the steps. In a workflow the developer decides them before the application runs, while in an agent Claude decides them as part of doing the task. Workflows therefore supply the predictability and reliability that most production applications need. Agents supply flexibility, which matters in scenarios where the exact path to a solution cannot be determined beforehand.